`@zoom/meetingsdk-react-native`, the React Native wrapper around Zoom's native Meeting SDKs, carries a versioning warning in the architecture notes of the partner-built Zoom plugin for Claude (anthropics/knowledge-work-plugins repository). Updates to the wrapper can change JavaScript signatures, while the native SDK versions, MobileRTC on iOS and ZoomSDK on Android, evolve independently. The notes give this as one reason why the package's layered design matters.